**The message text of `repository_read_only`**

In the beta Claude Tag API for Claude Enterprise organizations, the code `repository_read_only` arrives with status `400` and this message:

```text
repositories: an entry would raise read-only access that the bundle grants; send `read_only_repositories` too; `details.repositories` lists each one
```

It means that the request held only `repositories`, the write access list, and one of its added entries covers a repository that the Bundle treats as read-only. Two fixes exist. Include both lists if write access is what you want, or take out the entries shown in `error.details.repositories` so those repositories remain read-only.